**Can I swap the encryption key on an Anthropic workspace?**

*We attached an encryption key to a workspace through the Anthropic Terraform provider. Now we'd like a different key. Can I just change `external_key_id`, or edit the key resource?*

Neither route works. Attaching a key to an Anthropic workspace is final: after that, the key can't be detached and it can't be replaced by another.

Editing the key's own resource is closed off too. As soon as any workspace uses an `anthropic_external_key` resource, the `provider_config` argument of that resource can't be changed.

The way to use a different key is to create a new workspace with it. Grant Anthropic access to the new key before you attach it to that workspace.